A priced model on the main agent is not enough to create a spend-capped session in Claude Managed Agents. If a single agent in the multiagent roster, or the advisor, runs on a model that lacks a list price, creation fails with a 400, just as it would for an unpriced main agent. Models without a list price cannot be budgeted, so all of them need one before a session budget can be set.